During catalog imports, developers at a furniture marketplace routinely stop and restart their listing-writer agent on self-hosted Claude Managed Agents. They would like it to halt by itself when its sessions turn dangerous, and they wonder whether they could restart it afterward as usual.

Automatic pause in risk detection does the halting, and only an administrator can enable it. The everyday routine is unaffected: anyone allowed to update an agent can pause it and resume it. The exception depends on who did the pausing. When risk detection paused the agent, or when an administrator did, resuming it is limited to administrators.

In practice, a developer can undo her own pause once an import finishes. If the listing-writer stops because of automatic pause, she needs an administrator to bring it back, so the team should know whom to contact before asking for the feature.